Renewing a user's ID token next week, with no second login prompt, depends on a choice made during the original sign-in with Claude (beta). The user must have approved offline access, the permission under which an app keeps its access. That approval leads Anthropic to store a lasting link between the user's Claude account and the app, and this record is called a sign-in connection. Sign-ins that skip offline access never produce one.